`id`, `type`, `role`, `model`, `stop_reason`, `stop_sequence` and `usage` accompany `content` in a Claude Messages API response:

```json
{
  "id": "msg_018gCsTGsXkYJVqYPxTgDHBU",
  "type": "message",
  "role": "assistant",
  "content": [{"type": "text", "text": "Sure, I'd be happy to provide..."}],
  "model": "claude-opus-5-6",
  "stop_reason": "end_turn",
  "stop_sequence": null,
  "usage": {"input_tokens": 30, "output_tokens": 309}
}
```

The `type` is `"message"` and the `role` is `"assistant"`. The `usage` object reports two counts, `input_tokens` and `output_tokens`. In this example, `stop_reason` is `"end_turn"` and `stop_sequence` is `null`.